Claude in Chrome workflows, in which Claude operates web pages through the Chrome extension, can run on a schedule set up in Claude Desktop. Open Claude Desktop and create a scheduled task containing your prompt, plus a line asking Claude to use Claude in Chrome. Set the task to require your computer. The task works only while your computer is awake, with both Claude Desktop and Chrome open.